Dana bought her Claude Max subscription on her iPhone, through Claude for iOS. Now she is writing a script that summarizes her podcast's listener mail, and she wants to fund it with the API credit that comes with Max. After tapping around the phone app without success, she suspects that mobile purchases are left out.

They aren't. An eligible plan (Max, Ultra, or Team) bought through Claude for iOS or Claude for Android qualifies for the included monthly Claude API credits. What matters is where the claim is made: on claude.ai, in a web browser.

Dana opens claude.ai in a browser, goes to **Settings > Billing**, and in the **API credits** section selects the Claude Console organization where her script will run. The usual conditions still apply, so her plan must be active and she needs 7 days on it as a new subscriber.